A token copied from the wrong tunnel may still be in use where it came from. If your Claude Enterprise MCP tunnel client holds another tunnel's connect token, you'll find that token on the other tunnel's page; leave it unrevoked unless no install there depends on it. Your own install logs `invalid credential` in this case, and the fix is to replace the connect token. The same replacement also answers `HTTP 401 Unauthorized`, after you check the token's status on your tunnel's page.